**Anatomy of a PowerPoint shape in the pitch-deck skill**

The Pitch Agent plugin in the GitHub repository anthropics/financial-services includes a pitch-deck skill, and that skill carries a file called PowerPoint XML Reference. The file collects OOXML patterns for arrows, chevrons, text boxes, filled shapes, images and connector lines. It states that the patterns serve for reference and for targeted changes to existing elements, and that python-pptx should do the creating wherever it offers an API.

A shape is a `<p:sp>` element. Its first child, `<p:nvSpPr>`, holds `<p:cNvPr>` with an `id` and a `name`, followed by `<p:cNvSpPr/>` and `<p:nvPr/>`. No two shapes on a slide may share an ID. The second child, `<p:spPr>`, holds the shape's properties. Within it, `<a:xfrm>` places the shape with `<a:off>` and sizes it with `<a:ext>`, both measured in EMUs, a unit of which 914400 make one inch.

```xml
<p:sp>
  <p:nvSpPr>
    <p:cNvPr id="12" name="Chevron"/>
    <p:cNvSpPr/>
    <p:nvPr/>
  </p:nvSpPr>
  <p:spPr>
    <a:xfrm>
      <a:off x="3000000" y="2500000"/>
      <a:ext cx="400000" cy="600000"/>
    </a:xfrm>
    <a:prstGeom prst="chevron">
      <a:avLst/>
    </a:prstGeom>
    <a:solidFill>
      <a:srgbClr val="E67E22"/>
    </a:solidFill>
  </p:spPr>
</p:sp>
```

The form comes from the `prst` attribute of `<a:prstGeom>`, which wraps an empty `<a:avLst/>`. A chevron uses `chevron` and a down arrow uses `downArrow`. Rectangles, text boxes and pictures all use `rect`, while a straight connector uses `line`.

Color also lives in `<p:spPr>`. The fill is an `<a:solidFill>` around an `<a:srgbClr>` value. In the filled rectangle pattern, a border is added with `<a:ln w="12700">`, which contains a second `<a:solidFill>` for the border's own color. The `w` attribute is the border width, and 12700 EMUs equal 1 point. The value `E67E22` above is a placeholder, to be swapped for a brand color from the template.